Facing a blank page, a freelance developer named Yusuf needs to write instructions for a client's support agent. He wants the agent to investigate before it acts, and he would like proven wording to start from.

The customer-support breakout in Anthropic's agent-sdk-workshop repository gives him a model. Its careful starting system prompt, the `SYSTEM_PROMPT` in `config.py`, includes three instructions:

```
Look up the customer — their plan tier and history affect what you can offer
Search the knowledge base — most questions have a documented answer
If it requires account changes, refunds, or engineering work, add a note explaining your reasoning
```

On ticket T-1050, these lines lead the breakout's agent to see the `past_due` status, find the article `kb-duplicate-charges`, and record why it issued no refund. Yusuf can watch them work by running `./workshop breakout customer-support` and trying T-1050.